A developer building an internal reporting assistant has defined an agent and wants to start its first run, but has not yet said what kind of machine the agent's code should execute on. In Claude Managed Agents, that answer is an environment, and creating a session requires one: the session must be given an `environment_id`.

An environment is a reusable configuration template from which containers are spun up in Anthropic's infrastructure. The `environment_id` tells the session which template to use. The developer creates the environment first, here with the TypeScript SDK, which adds `managed-agents-2026-04-01` automatically:

```ts
const env = await client.beta.environments.create({
  name: "my_env",
  config: {
    type: "cloud",
    networking: { type: "limited", allow_package_managers: true, allow_mcp_servers: true },
  },
});
```

The reporting assistant then passes that environment's identifier as `environment_id` when it creates each session.